**The `workspace_ids[]` filter of List Telemetry Destinations**

`workspace_ids[]` is an optional query parameter, an array of strings, on the Claude API endpoint `GET /v1/organizations/telemetry_destinations`. It narrows the result to telemetry destinations that cover at least one of the listed workspaces, so a destination does not have to cover all of them. Each value is a workspace ID of the form `wrkspc_...`, and one request can carry at most 100 IDs. Here the shell variable holds such an ID.

```bash
curl -G https://api.anthropic.com/v1/organizations/telemetry_destinations \
    --data-urlencode "workspace_ids[]=$WORKSPACE_ID" \
    -H 'anthropic-version: 2026-10-21' \
    -H "Authorization: Bearer $ANTHROPIC_API_KEY"
```